**`claude_code.api_response_body`**

`claude_code.api_response_body` is an OpenTelemetry event that Claude Code logs for successful API responses. Its `event.name` attribute is `"api_response_body"`. Claude Code emits it only when the `OTEL_LOG_RAW_API_BODIES` environment variable is set, so enabling telemetry alone doesn't produce it. The variable takes `1` for inline mode or `file:<dir>` for file mode.

```bash
export CLAUDE_CODE_ENABLE_TELEMETRY=1
export OTEL_LOGS_EXPORTER=console
export OTEL_LOG_RAW_API_BODIES=1
claude
```